**Q: I've built plenty of APIs where the JSON Schema, the validation code and the TypeScript types were three separate things. How much of that do I write for a tool in MCP TypeScript SDK v2?**

You write one schema. A tool's `inputSchema` is an object schema built with the Zod library: `z.object({...})`, or `z.strictObject({...})` to reject unknown arguments. From it, the SDK derives the JSON Schema that clients see, validates arguments before your handler runs, and infers the handler's argument types with no annotation needed. This shortened version of an example in Anthropic's mcp-builder skill rejects any argument other than `query`:

```typescript
import * as z from "zod/v4";

const SearchInput = z.strictObject({
  query: z.string().min(2).max(200).describe("Text to match against user names and emails")
});
```